**Q: What does "tool" mean in Claude Code? And how would I know what Claude actually did on my machine, as opposed to what it says it did?**

A tool is a capability that Claude can invoke. Reading a file is one, and editing, running bash and searching the web are others.

As for checking the work, each tool call appears in the session's transcript, so you can see exactly what happened. If you ask Claude Code to fix a failing test and it reads a file, edits it and runs a bash command, each of those steps shows up in the transcript as a tool call that you can look at yourself.